**My understanding is that the Zillow plugin for Claude just returns lists of homes matching a search. It can't tell me about one specific address or an area, right?**

That's mistaken. The Claude marketplace listing for Zillow describes four kinds of information besides search results. The plugin gets detailed property information by address, so a single home can be looked up. It offers real estate insights for cities and neighborhoods. It gives access to Zestimates, which are Zillow's home value estimates. It also helps users understand local market trends. The tool names reflect this range: `zillow_property_details_by_address_or_name` is named for individual properties, `zillow_city_neighborhood_real_estate_information` for areas, and `get_zestimate` for the value estimate.